The placeholder `~~knowledge base` in the policy-lookup skill of Anthropic's human-resources plugin stands for a knowledge base connector. When such a connector is connected, the skill instructs Claude to do two things: search the employee handbook and policy documents automatically, and cite the specific document, section and page number that an answer comes from.